Dana, Primary Owner of a consultancy's Claude for Teams organization, pastes a documented Claude Code setting into the managed settings editor on claude.ai. Part of her JSON gets underlined, the editor shows `Errors detected in schema`, and she assumes she can't deploy.

She can still save. That editor, at **Organization settings > Claude Code > Managed settings**, holds server-managed settings for Claude for Teams and Claude for Enterprise organizations, and its schema can lag behind Claude Code releases, so a valid setting may be flagged. Dana should make two checks on the underlined part: that it is a documented setting value or hook event, and that it isn't a duplicate key. If both hold, she clicks **Save with errors**. Claude Code validates the settings when it loads them, and clients receive the update on their next startup or hourly polling cycle.